A personal-finance video channel wants a Costco valuation spreadsheet for its next episode. The developer's Python script already has a `client` and an open `session`, and its draft sends the goal followed by a "please begin" message.

Claude Managed Agents (beta) needs only the first step. Send a `user.define_outcome` event containing a description and a rubric, the markdown criteria that a grader scores:

```python
RUBRIC = "- Projects revenue for at least 5 years forward"

client.beta.sessions.events.send(
    session_id=session.id,
    events=[
        {
            "type": "user.define_outcome",
            "description": "Build a DCF model for Costco in .xlsx",
            "rubric": {"type": "text", "content": RUBRIC},
            "max_iterations": 5,
        }
    ],
)
```

The agent starts working as soon as the event is received, so no additional user message event is required, and the "please begin" step can be deleted. The optional `max_iterations` defaults to 3 and allows up to 20.